**I'd like to pin my Claude Managed Agents sessions to a fixed agent version, but where do I find the number?**

Both `agents.create()` and `agents.update()` include `version` in their response. Read it there and save it next to the `agent_id`, so you have the pair when starting sessions. For an agent that already exists, call `GET /v1/agents/{id}` and read `.version`, which holds the current latest version.

In the Python SDK, with `agent` being the object one of those calls returned, you pin like this:

```python
session = client.beta.sessions.create(
    agent={"type": "agent", "id": agent.id, "version": agent.version},
    environment_id=environment_id,
)
```